Kwame plans releases for a team that ships a Model Context Protocol (MCP) client. He has heard that improvements to tool results are coming and wants to pencil delivery dates into his schedule.

The MCP Core Primitives Working Group, which is doing that work, had not set any dates when its initial charter appeared on 2026-11-11. The charter listed three active work items:

| Item | Status on 2026-11-11 | Target date |
| - | - | - |
| Tool result shape | Problem statement approved | To be confirmed |
| Tool result stability | Problem statement seeking feedback | To be confirmed |
| Tool result audience | To be confirmed | To be confirmed |

Success criteria were also left for the leads to define. Kwame therefore has no date from the charter to plan around, and he can watch the `modelcontextprotocol/core-primitives-wg` repository, where proposals are developed, for progress.